**Spotting an incomplete MCP directory listing**

A large MCP (Model Context Protocol) directory resource may not be listed in full by the TypeScript Agent SDK, so the `resources` array can hold fewer entries than the directory has children. The count of omitted children is reported in `leftOut`, an optional number returned by `ReadMcpResourceDirTool`. It is available from Claude Code v2.1.339 onward. Because the SDK version tracks the Claude Code version it bundles, using the field takes an SDK release with the same patch number or a later one.